**A stranger's message with an attached link**

Someone outside your control submits text that includes an image link, and your application relays it to a session on your self-hosted Claude Managed Agents server. Once the Claude API loads that link, whatever data is embedded in the address reaches the named site, whichever site it is. Neither switching web tools off nor adjusting the server's web or MCP settings covers this case. The safeguard is to inspect image and document URLs from untrusted senders first, then send the message.